# How to Make a Claude Video Creation Agent Check Its Own Output

This guide is for developers building an agent with the Claude API. The example task is to create a video on Python and post it to social media, with tools such as bash available to Claude. A system prompt is the set of standing instructions sent to Claude along with the task and tools. It can guide Claude to inspect its environment, meaning to observe the results of its actions, and that guidance becomes especially important for complex work like video generation.

## Step 1: List what the agent must do

Producing the video with tools like FFmpeg is only one of three jobs. The agent also has to verify that the audio dialogue is placed correctly, and it has to check that visual elements appear as expected.

## Step 2: Give Claude a check for the audio

Instruct Claude to run whisper.cpp through the bash tool and generate caption files with timestamps. The timestamps let Claude verify where the dialogue falls in the video.

## Step 3: Give Claude a check for the visuals

Tell Claude to use FFmpeg to extract screenshots from the video at regular intervals, so that it can inspect the output visually.

## Step 4: Require a comparison with the request

Finish by having Claude compare what it generated against the original requirements.

## Resulting system prompt instructions

```text
- Use the bash tool to run whisper.cpp and generate caption files with timestamps to verify dialogue placement
- Use FFmpeg to extract screenshots from the video at regular intervals to visually inspect the output
- Compare the generated content against the original requirements
```